`list` on `client.files` behaves differently depending on how its result is read. Looping over the result directly lets the Anthropic Python SDK paginate automatically, so every file in the Claude Files API appears, across all pages:

```python
for f in client.files.list():
    print(f"{f.id}: {f.filename} ({f.size_bytes} bytes)")
```

Reading the result's `.data` attribute gives the first page and nothing beyond it, which suits only code that wants just that page. The call needs SDK 0.124.0 or later and no beta header. Amazon Bedrock and Google Vertex AI do not have the Files API.